**How do I make Claude Code read a sibling package's CLAUDE.md when I add that package to my session?**

Set the `CLAUDE_CODE_ADDITIONAL_DIRECTORIES_CLAUDE_MD` environment variable and add the package with the `--add-dir` flag:

```bash
CLAUDE_CODE_ADDITIONAL_DIRECTORIES_CLAUDE_MD=1 claude --add-dir ../shared
```

Claude Code then loads the CLAUDE.md and `.claude/rules/` files from `../shared`, along with granting access to its files. The variable also covers directories added with the `/add-dir` command.

It has one limit. Directories listed in the `additionalDirectories` setting are unaffected by the variable, and their CLAUDE.md and rules files do not load. If the sibling is currently granted through that setting and you want its instructions, add it with `--add-dir` or `/add-dir`.